"How to control costs and show ROI for Claude Code on Google Cloud" is a technical webinar available on demand on claude.com. ROI stands for return on investment. The webinar says that teams running Claude Code at scale eventually get the same two questions, which it words as "What is this costing us, and are the results worth the investment?" It sets out to show viewers how to answer both. The featured speakers are Roy Arsan, Applied AI, Anthropic, and Ivan Nardini, Developer Relations Engineer (AI/ML) at Google Cloud.